A Claude for Government tenant administrator may find no seats on Anthropic-managed tiers to distribute on the **Seats** page. This happens when no billing account has been given a seat pool, and setting up the pool is Anthropic's job rather than the administrator's. Self-managed seat tiers, which organizations create themselves, remain available for giving users seats. The tenant admin portal's Readiness page flags the missing pool under the check **Configure the seat pool**.